Sharing a Slack channel with another workspace changes which Claude Tag Bundles apply in that channel. Each Bundle is a named set of access, such as connectors, repositories, plugins, credentials, and domains, that lets Claude work with a team's tools where it's attached. Teams that manage attachments with the Claude Tag API (beta, Claude Enterprise organizations only) should plan for shared channels to differ from unshared ones.